Helen heads operations at a manufacturer whose teams track their work on shared boards. She is open to AI agents helping there, but she wants a say over what they can reach, sign off on and pay for.

The company monday offers agents for this setting. Anthropic announced monday agents on November 4, 2026 as an addition to Claude Marketplace, where teams find partner tools and services to help them get more from Claude. According to Anthropic, monday agents work inside projects, boards, docs and meetings, using their owners and deadlines as context.

On Helen's concern, they help teams control what AI can access, approve and spend. Anthropic names five kinds of teams: PMO (project management office), IT, marketing, finance and operations. Helen can request to buy from monday's listing on Claude Marketplace.